`include_default` is an optional boolean query parameter accepted by List Workspaces (`GET /v1/organizations/workspaces`) in the Claude API. It governs whether the organization's default Workspace is part of the response. Because the parameter defaults to false, that Workspace is left out of an ordinary request. Passing true brings it in:

```
GET /v1/organizations/workspaces?include_default=true
```